**Checking whether an EFS bucket can take Transcripts and Safety Cases**

To learn whether your own bucket can hold Transcripts and Safety Cases on Claude Platform, read the names of the roles that give Anthropic access to it. A bucket with fixed names like `anthropic-efs-ingest` is not eligible. The remedy is a new bucket, chosen for both storage settings: **Sealed Safety Data storage** and **Safety Case and Transcript storage**. An eligible customer-owned storage bucket in the Enterprise Frontier Safeguards (EFS) beta has roles whose names begin with `anthropic-efs-<RoleDigest>-`.